**Context editing and the prompt cache**

Context editing on the Claude API removes older content from a long conversation on the server side. It interacts with prompt caching: every clear restarts the cache at the point where content was cleared. Two practices follow. First, make each clear large enough that the restart is worth it. Second, check recall on an eval, that is, test whether the application's results hold up once the older content is gone.